The content-creation skill of Anthropic's marketing plugin, in the knowledge-work-plugins GitHub repository, ends its guidance on call-to-action (CTA) placement with two recommendations. A CTA can be placed in-line within the content when it is contextually relevant, for example at the mention of a related guide. On long-form pages, the primary CTA should be repeated at the bottom.